**We're about to sign with a Polish company. Can the Lawtern plugin in Claude look them up in official registers, and if so, which ones?**

It can, through the podmioty skill, which verifies a counterparty, client or company in registers via Lawtern. The registers named in the plugin's listing include KRS, where it covers both the extract and the history of representation, along with CEIDG and REGON. It also covers the VAT White List (Biała Lista VAT) and the bank account, VIES, and beneficial owners through CRBR. Entity verification is one of the areas that the Lawtern plugin's package of law-firm skills is built for. The listing states that Lawtern's answers are informational and do not constitute legal advice.